**Our org has HIPAA enabled. Can we pull Cowork sessions that ran on people's laptops, and how far back does that go?**

Yes, provided your organization has both enabled HIPAA and turned on the Compliance API. With those two conditions met, Anthropic captures the Claude Cowork sessions running on members' computers, which lets your organization retrieve them through the Compliance API.

The window is the most recent 30 days. A shorter retention period takes precedence: if your organization's retention period is, say, 14 days, the Compliance API returns sessions from those 14 days instead of the full 30.